**Request parameters that break going from `anthropic` 0.x to 1.x (Python): short list, please.**

There are two groups to search for.

The first is the sampling arguments `temperature`, `top_p` and `top_k`. The Messages methods and `beta.messages.tool_runner()` no longer accept them and raise `TypeError` when they are passed. In `messages.batches.create()` params only a type checker objects, since the key is still forwarded at runtime. The usual fix is to delete them.

The second is `output_format` when its value is a raw dict or TypedDict, such as `{"type": "json_schema", ...}`. That value moves to `output_config={"format": {...}}`. A Pydantic model or class passed as `output_format=Order` to the `parse()`, `stream()` or `tool_runner()` helpers, or to the non-beta `messages.count_tokens()`, is unaffected and stays as written.